**I'd prefer not to hand login tokens around through MCP tools. Is there another way to sign users in to the site I embed in my MCP App in Claude?**

There is, provided that your sign-in pages can be framed. In that case you can show a sign-in form inside the `<iframe>` itself, so no token passes through a tool. In the token approach, a client can still let the model call the token tool, which can put the token into the conversation.

If your site restricts which pages can frame it, its `frame-ancestors` directive must list both `https://claude.ai` and your connector's exact sandbox host, the subdomain of `claudemcpcontent.com` that serves your app's UI. Claude passes no session to the site, so the session has to live inside the frame.